**Q: I maintain a Java integration that's pinned to a Claude model from before 4.6. How do I turn on thinking there, and are there limits on the number I give it?**

Older Claude models use a fixed thinking budget, a token count that you set through `ThinkingConfigEnabled` in the Java SDK. Two rules apply to the number: it must be at least 1024, and it must be smaller than `maxTokens`. These calls on the `MessageCreateParams` builder satisfy both:

```java
.maxTokens(16000L)
.thinking(ThinkingConfigEnabled.builder().budgetTokens(4096L).build())
```

A budget equal to `maxTokens` breaks the rule, since it has to be strictly less. This form belongs to pre-4.6 models. For Claude 4.6 and later, adaptive thinking (`ThinkingConfigAdaptive`) is the recommended mode.